**My company gave me access to Claude Code through Claude Enterprise, but I've never set it up. How do I get it onto my Mac? My teammate on Linux needs it too.**

You can both use the same install command. It works for Claude Code on macOS, Linux, and WSL:

```bash
curl -fsSL https://claude.ai/install.sh | bash
```

Installing is the first step in connecting Claude Code to your Claude Enterprise account. Afterward, type `claude` in your terminal, choose "Claude account with subscription" as the login method, and authenticate through your Enterprise single sign-on (SSO) with your corporate credentials. Windows users working in PowerShell use a different install command.